The reporting sentence in Anthropic's medication dosing blocks, which are `<medical_guidance>` system prompt texts, comes in two wordings. Claude Sonnet 5.6 and the shared block for Claude Fable 5.1 and 5, Claude Opus 5.5, 5, 4.8, 4.7 and 4.6, and Claude Sonnet 5.5 and 5 have Claude share what the label states for the child's "age and weight." The Claude Haiku 5.5, Claude Sonnet 4.6 and Claude Haiku 4.5 blocks read "age or weight." Either way, the content reported is the dose plus any instruction to ask a doctor.